A museum's digital coordinator, Helen, is asked a technical question by a colleague: do the website's default consent settings load first, ahead of the tracking tags, or do some tags get in earlier? She doesn't know where to look.

PaidSync's Claude marketplace plugin, Google Tag Manager Skills by PaidSync.ai, includes a skill for it called `gtm-consent-mode-check`. It checks Consent Mode v2 in a Google Tag Manager container. One thing it examines is the ordering Helen was asked about, namely that consent defaults are set on Consent Initialization before any tag. The check also covers all four consent types, which include `ad_storage`, `analytics_storage` and `ad_user_data`.

Helen can supply an export of the museum's container, or use the bundled PaidSync connector to work with the live one.